**Matter workspaces in the ip-legal plugin**

The ip-legal plugin (the IP Counsel Plugin) in Anthropic's claude-for-legal GitHub repository includes a skill called matter-workspace. A matter workspace holds the context of one client or engagement apart from every other. The skill is aimed at multi-client private practice, whether solo, small firm or large firm, where context from one matter must not leak into another. It also serves the case in which a substantive skill needs to know which matter it is working in. The skill calls itself "the thin file-management layer" that makes this separation hold.

A practitioner runs it as `/ip-legal:matter-workspace` with the arguments `<new | list | switch | close | none> [slug]`, where a slug is the short name of a matter. The five subcommands divide the work this way:

- `new <slug>` runs a short intake and creates the workspace.
- `list` shows the matters with their status and an active flag.
- `switch <slug>` sets the active matter.
- `close <slug>` archives a matter.
- `none` detaches from any active matter, so that work continues at practice level only.

One line records which matter is active. The practice-level CLAUDE.md, which is the plugin's practice profile, has a section headed `## Matter workspaces`, and the `Active matter:` line in it is the single source of truth. No separate state file exists. Running `switch` edits that line, and running `none` sets it to `none — practice-level context only`.

The same file controls how strict the separation is. The skill says that it never reads across matters unless `Cross-matter context` is `on` in the practice-level CLAUDE.md.